In a veterinary clinic's appointment agent, one response asked to run the clinic's own calendar function and also asked the stronger model for guidance. The guidance was missing from the reply, and the developer wondered whether to trigger it by hand.

No extra step is needed. The agent pairs a client tool, which the application runs, with the advisor tool, which Anthropic runs server-side so the executor model can consult an advisor model. The advisor tool is in beta on Claude's Messages API (header `advisor-tool-2026-03-01`). When the executor calls both in one turn, the response ends with `stop_reason: "tool_use"` and the advisor call stays pending.

The application runs the calendar function and sends its `tool_result` block as it normally would, keeping the assistant content intact. The pending advisor call then runs at the start of that next request. The advisor tool has to remain in `tools`, because a call is still pending.